# Troubleshooting: Claude Code messages that depend on where the session runs

A Claude Code session can run in one place while you look at it from another. It may be a cloud session, a session started from a Claude app, or a Remote Control session, which runs on a computer and is followed from your other devices. For the four messages below, the location of the session or the command decides the fix.

**Symptom:** `Remote Control doesn’t show this conversation’s earlier messages on your other devices`, or a notice that begins `Earlier messages aren’t shown here because`.
**Fix:** Go to the computer that runs the session and read the earlier messages there.

**Symptom:** A Remote Control session displays text containing `wasn’t run on your computer` or `weren’t run on your computer`.
**Fix:** Read the whole message. It states its own fix, so follow that instruction.

**Symptom:** A cloud session displays `Authentication error · This may be a temporary network issue`.
**Fix:** Send your message again.

**Symptom:** `Programs started in a Claude app session can't use the app's sign-in`.
**Fix:** Identify the machine where the `claude` command ran, open a terminal on that machine, and run:

```bash
claude auth login
```

Two of these fixes point to a specific machine. Earlier Remote Control messages are read on the computer running the session, and `claude auth login` is run on the machine that executed `claude`. The other two need no change of location: resend the message in the cloud session, and follow the printed instruction in the Remote Control session.